**Four plausible assumptions about the Compliance API, and why each fails**

*"Every chat message should be accompanied by a view event."* The Activity Feed of the Claude Compliance API includes `claude_*_viewed` types such as `claude_chat_viewed`, but how often they occur follows the way each app loads its data. An afternoon with many chat messages and no `claude_chat_viewed` activity is not, taken alone, evidence of lost records. Judge completeness from the paginated traversal and from the overlap or reconciliation pass used with window polling, the pattern that reads the feed in time ranges bounded by `created_at.gte` and `created_at.lt`.

*"It can replay what our backend sent to the Claude API."* Prompt text and model responses from Claude API workloads that authenticate with an API key are not part of the Compliance API, and neither are those from Claude Console. A single exception exists: the Safety Cases API returns a flagged message.

*"A session transcript shows Claude's reasoning."* Transcripts hold user prompts, assistant responses, and tool activity, and nothing more. Thinking blocks are excluded. The presence of tool activity does not extend to tool setup: tool definitions and MCP server configuration are missing from local transcripts (sessions on users' machines) and remote transcripts (sessions in the cloud) alike.

*"Downloading an attachment gives back the uploaded file."* claude.ai stores some Word, PowerPoint, and PDF uploads as extracted text. For those attachments the file content endpoint serves the extracted text, and the original document is not obtainable through the Compliance API. A parser that expects a slide deck may therefore receive text.